# What to ask after the first comparison: a decision guide

Claude in Chrome, Claude's browser extension, finishes a product comparison with two things: a Google Doc in which the winning product for each category is highlighted, and a quick recommendation. The best follow-up depends on how close you are to buying.

**You are still collecting candidates.** A late discovery doesn't require a fresh comparison. Claude adds the newcomer to the document that already exists and updates the results.

> I just found one more laptop option. Can you add it to the doc and update the comparison?

**You have a favorite on paper but want owners' opinions.** Have Claude scan what actual buyers wrote. It summarizes the praise and the complaints that come up most often.

> The MacBook looks like the best specs, but what are people saying about it? Can you check reviews and tell me if there are any common complaints I should know about?

**You doubt the battery figure.** Numbers published by manufacturers are often optimistic. Claude can look through reviews for real-world battery tests to set beside them.

**You have made up your mind.** The remaining question is where to buy. Claude can visit multiple retailers and report the lowest current price.

> I think I want the MacBook Pro. Can you check a few sites and find where it's cheapest right now?

All of these requests continue the same conversation that produced the comparison.